**Q: We use Claude Code on Bedrock, and a sister team uses Vertex AI. What happens to sessions if an admin pulls access to the default model?**

Claude Code 2.1.285 (September 29, 2026) improved this case for both Bedrock and Vertex AI. When an admin removed access to the default model, sessions switched to an older available model of the same tier instead of failing, and session titles and summaries fell back along with them. The same release adjusted the model checks that Claude Code runs at start-up on Bedrock and Vertex: models that your account cannot use were remembered for up to a day instead of being re-checked on every launch.